With citations enabled, Claude returns the document passages that support its statements, and this feature is eligible for HIPAA readiness. The recorded HIPAA status is Eligible, and the endpoint it applies to is `/v1/messages`, which is the Messages API. An application that needs HIPAA readiness can use citations in requests to that endpoint. All Claude models support the feature there, whereas Managed Agents does not offer citations at all.